`name`, `server`, `clientId`, and `tenantId` are the four required fields of the local Microsoft 365 connector's entry in `managedMcpServers` in Claude Desktop on 3P. `name` is a unique display name that users see in connector settings. `server` must be `microsoft365`. `clientId` is the Application (client) ID of the Entra app registered for local mode, and `tenantId` is the Directory (tenant) ID. Combining `server` with `url`, `transport`, or `command` gets the entry rejected.

```json
{
  "name": "Microsoft 365",
  "server": "microsoft365",
  "tenantId": "DIRECTORY_TENANT_ID",
  "clientId": "APPLICATION_CLIENT_ID"
}
```